`prefix_mismatch_behavior`, under `thinking.block_binding`, is one of two exits from the Claude API's 400 error "The block is bound to a different conversation." Set it as shown, with the `thinking-binding-controls-2026-08-01` beta header, on the retry and on each later request in that conversation:

```json
{"thinking": {"type": "adaptive", "block_binding": {"prefix_mismatch_behavior": "drop_block"}}}
```

On Claude Sonnet 5.5 and Claude Haiku 5.5, `block_binding` works only with adaptive thinking. The second exit is manual: delete the block that the error names, plus every `thinking` and `redacted_thinking` block after it in that message and all later messages, retry, and never resend them.